Discount codes are the sensitive part of a furniture store's PHP chatbot: Claude may create them, but the shop owner wants a veto. The bot runs on the Claude API PHP SDK's tool runner (beta), which executes tool functions automatically.

Each iteration yields the assistant message before the tools run, so the code can inspect the calls and answer them itself. This take-over looks like this in PHP:

```php
$runner->pushMessages(
    ['role' => 'assistant', 'content' => $message->content],
    ['role' => 'user', 'content' => $toolResults]
);
```

It blocks the function provided `$toolResults` contains a `tool_result` for every call in `$message`. If Claude asked for two codes in one turn, both calls need an answer. Pushing only the assistant turn leaves the tools to execute, and the codes get created. The loop also needs a limit on turns. Alternatively, a check inside the tool's run function that returns a "user declined" result works in every SDK.